Four months of the Max plan for the Claude apps, a reward worth $400, was once offered to existing Claude users who brought in new people. An eligible user on the Free, Pro or Max plan shared a personal referral link so that friends and family would try Claude 4. Each qualifying sign-up counted as an entry in a random drawing, so a referral gave a chance at the prize and did not guarantee it. This promotion was the Claude 4 Invite Contest.